**Q: I typed `/heapd` in Claude Code and got a "No commands match" message. That proves `/heapdump` isn't available to me, right?**

It doesn't prove that. `/heapdump` is a hidden command, one of a few that Claude Code keeps out of the `/` menu by design, and a partial name never surfaces a hidden command. When the fragment you typed matches nothing visible, Claude Code shows its usual `No commands match "/name"` message even though the hidden command is available.

The message looks identical whether a command is unavailable or merely hidden, so it can't settle the question. Keep typing until the whole name, `/heapdump`, is entered. Claude Code lists it at that point, and submitting the full name runs it.